When an administrator connects Claude to an nCino environment, the identity used for authentication is that person's nCino identity. OAuth 2.0 handles the sign-in, together with two named features: PKCE and dynamic client registration. This is the authentication method of the nCino MCP, the Claude marketplace connector for managing and troubleshooting nCino configuration in conversation.